Omar is filling in the header of a skill he built for his support team's Claude Code plugin. He wants Claude to pick it up at the right moments and doesn't know how to phrase the summary line.

That header is the YAML frontmatter of SKILL.md, and its name and description determine when Claude uses the skill. The skill-development skill in the plugin-dev plugin calls for a third-person description with trigger phrases: the concrete, specific words users would actually say. Its template has three fields:

```yaml
---
name: Skill Name
description: This skill should be used when the user asks to "specific phrase 1", "specific phrase 2", "specific phrase 3". Include exact phrases users would say that should trigger this skill. Be concrete and specific.
version: 0.1.0
---
```

Omar swaps the placeholders for exact requests his teammates type.